Multiple risk levels give a Claude content moderation system adjustable aggressiveness. The developer creates several categories, each representing a degree of risk, in place of a binary choice between moderating a message and leaving it alone. The application can then attach a different action to each level. One arrangement blocks user queries automatically when they are deemed high risk, while users who accumulate many medium-risk queries are flagged for human review.